**What permission does my key need to list Claude activity events, and what comes back?**

Any key that carries the `read:compliance_activities` scope can read the Compliance API's Activity Feed with `GET /v1/compliance/activities`. This call uses a Compliance Access Key, and `limit=1` narrows the result to your organization's most recent event:

```bash
curl --fail-with-body -sS \
  "https://api.anthropic.com/v1/compliance/activities?limit=1" \
  -H "x-api-key: $ANTHROPIC_COMPLIANCE_ACCESS_KEY" \
  -H "anthropic-version: 2026-10-21"
```

A successful response is a JSON object with four fields. `data` holds an array of `Activity` records, one per event, and next to it sit `has_more`, `first_id`, and `last_id`. With a single event returned, `first_id` and `last_id` both show that event's `id`.